After rotating certificates on his agency's MCP tunnel, a systems administrator wants the old one to stop being accepted, yet he hesitates because he doesn't want the entry wiped out altogether. Archiving does what he is after. The Claude Admin API's beta Archive Tunnel Certificate endpoint, `POST /v1/organizations/tunnels/{tunnel_id}/certificates/{certificate_id}/archive`, removes the certificate from the set that Anthropic trusts for that tunnel, and it keeps the certificate record instead of deleting it.

Trust ends, and the record stays. The returned object carries an `archived_at` timestamp.

One caution applies to where he sends the call. This Admin API endpoint is deprecated in favor of `/v1/tunnels` on the Claude API and will be removed after a migration window, so it suits only an existing integration during that window.